The `beta` namespace of the Anthropic Python SDK holds the Admin API method that signs a Claude Enterprise member out on every browser and device. Its full path is `client.beta.organization.users.sign_out`, whereas `list`, `retrieve`, `update` and `remove` are found under `client.organization.users`. The endpoint is in beta and requires the header `anthropic-beta: admin-user-sign-out-2026-10-08`, which the SDK sends without any extra code. This example reads the Admin API key from `ANTHROPIC_API_KEY`:

```python
import anthropic

client = anthropic.Anthropic()

user = client.beta.organization.users.sign_out("user_01AbCdEfGhIjKlMnOpQrSt")

print(f"id: {user.id}")
```